**Always ask and scheduled tasks in the Microsoft 365 connector**

**Always ask**, an organization limit for tools in Claude's Microsoft 365 connector on Team and Enterprise plans, has Claude ask at least the first time it uses the tool in a conversation. For scheduled tasks in the cloud, the outcome varies: a task may wait for approval, or it may finish without the tool. An organization that wants to keep scheduled tasks from using a tool should select **Blocked** for it.